Lena, a language tutor, asks Claude to convert a lesson recording that she saved in Downloads. Claude replies that the file isn't accessible from the current server configuration. She can see the file on her screen and assumes that something is broken.

What she met is a boundary set by roots in the Model Context Protocol (MCP). Roots are the specific files and folders on a local machine that an MCP server has been granted access to. Her server was granted only the Desktop folder, and its developer implemented the root check, which the MCP SDK does not perform automatically. When Claude tries to access a file outside the approved roots on such a server, it gets an error and can report the problem to the user. For the request to succeed, the recording has to sit inside an approved root.